**Q: I asked the Agent SDK workshop demo to research Apple and got "No news found for 'Apple'". Is the news lookup down?**

Nothing is down. The tools in Anthropic's anthropics/agent-sdk-workshop repository are mocks that know only the fictional companies, customers and services in the workshop's data files. Real companies produce errors like the one you saw, or "No customer data available".

The guided demo knows three companies: Tinplate Merchant Systems, Bucklefern Commerce Holdings and Ironvane Freight Systems. Ask about one of those instead. Each breakout has its own data, so check `data/*.json` to see what is available there. The error messages list what is known, which means that the agent will usually self-correct after hitting one.